Key material for a Claude API Workspace's customer-managed encryption key (CMEK) is rotated on the cloud KMS that holds the underlying key, not by pointing the Workspace at a new one. The ID recorded on the Workspace is unchanged by such a rotation. Swapping or removing the key is ruled out because the field that stores this ID accepts a key only once. That write-once field is `external_key_id`, part of the `BetaWorkspace` object returned by the beta endpoint `POST /v1/organizations/workspaces`.